The `updated_at` field of a Safety Case moves for different reasons in the two places Anthropic provides it. In the Safety Cases API (beta, Compliance API), it also changes when a Safety Notice, a message from Anthropic, names that case. In a Safety Case file, written to your own cloud bucket, it changes only when Anthropic writes the file. Precision differs as well: API times include fractions of a second, like `2026-11-23T18:42:07.106255Z`, while file times are whole seconds, and a file's `created_at` can be slightly earlier.